Zero, two or three: a cloud platform lists one of these numbers of models from a single Claude family for classifier refusals, the Messages API responses in which a safety classifier declined the request. Zero applies to Microsoft Foundry (hosted on Azure). Two applies to Amazon Bedrock, which has versions 5.1 and 5 but lacks 5.2. Three applies to Microsoft Foundry (hosted on Anthropic), Claude Models on Google Cloud, Claude Platform on AWS and Amazon Bedrock (bedrock-runtime). The family is Claude Fable: Claude Fable 5.2, Claude Fable 5.1 and Claude Fable 5.